**What does Claude mean by an "artifact"? I keep seeing the word.**

In Claude, an artifact is anything Claude makes for you. That covers a design, an animation, a slide deck, a document, a dashboard, or a small interactive tool. When Claude produces one, it opens beside your conversation. From there you can do three things with it: edit it, return to it later, and share it with other people through a link. So if you ask Claude for a presentation or a one-page document, the result you see next to the conversation is an artifact, and the feature as a whole is called Claude Artifacts.